Every Monday, Tomasz, who maintains an open-source library, checked his recurring jobs in the Code tab of Claude Desktop by looking at them laid out on a calendar. After an update he found only cards and spent ten minutes hunting through menus for the switch to bring the calendar back.

He could not find one because the view had been removed. Claude Desktop v2.110.0 (2026-09-15) removed the calendar view from the Routines page in Code, and from that release routines always showed as cards. The card layout was the intended result of the update, so it does not point to a broken install or a setting he changed by accident. To review his routines on that version, Tomasz opens the Routines page and reads through the cards.